**An eligibility limit on gateway-routed Claude Code sessions**

Routing Claude Code through an LLM gateway brings a limit that is separate from technical compatibility. The limit comes from the connection route itself, so exposing a supported API format, forwarding the required headers, and relaying streams correctly do not lift it. Any session that passes through the gateway is ineligible for the HIPAA configuration, which only some sign-in and connection methods qualify for.